Too many online shoppers who ask about a car never write back, and a sales manager at a dealership wants evidence that AI-written messages would bring more of them in for a drive. One published result comes from Cox Automotive. According to Anthropic's case study, Cox Automotive more than doubled consumer lead responses and test drive appointments through its VinSolutions CRM platform with Claude; the headline figure is given as a 2x increase. VinSolutions CRM handles communication between dealers and consumers. It uses Claude, accessed through Amazon Bedrock, to generate personalized emails and texts based on real consumer shopping interests, and the system checks vehicle information against Cox Automotive's proprietary database. The AI-generated messages are presented to the user for validation and acceptance.